A data engineer complains that long Claude Code answers cut off partway, always after a stretch of silence. His company routes sessions through Claude apps gateway on AWS, behind an Application Load Balancer (ALB).

With an Amazon Bedrock or Claude Platform on AWS upstream, a gateway older than v2.1.229 sends nothing while the upstream is quiet, such as during extended thinking. The ALB's default is to close a connection after 60 idle seconds, so the stream drops.

Either change fixes it. The administrator can update the gateway to v2.1.229 or later, or set the ALB attribute `idle_timeout.timeout_seconds` to `3600` using `modify-load-balancer-attributes`. On EKS, the Ingress annotation does the same:

```
alb.ingress.kubernetes.io/load-balancer-attributes: idle_timeout.timeout_seconds=3600
```